The MCP Tool Annotations Interest Group gives a specific reason for its existence in its charter of 2026-04-20. At that date, six independent SEPs (the proposals through which the Model Context Protocol specification is changed) proposed changes to annotations. Each of the six solved real problems, but they lacked a coherent, cross-cutting perspective. A dedicated group can bring that perspective, and supplying it is the motivation behind this Interest Group.